A shared calendar at a bicycle rental company carries the reminder "renew Claude link secrets" every January. The developer who added it picked the interval by guesswork, and also has no idea whether the setup can keep growing as new cities open.

Both questions have defined answers for MCP tunnels in Claude Enterprise. The credentials have set lifetimes and the feature has set maximums, published together under Limits and credentials. The developer takes reminder dates and growth plans from those values.

The yearly guess would already be wrong for a research preview tunnel marked "This is a beta tunnel": its server certificate expires after 90 days, so renewal on Helm or Docker Compose must be running. Rotation also needs care. On release 3.0.0 or later, rotating a **Beta token** disconnects the tunnel clients that use it, so it isn't rotated for an upgrade.